# Code review: an eval exporter built on Claude API OpenTelemetry spans

The change under review reads spans (single steps in a trace) from a Go service that has Anthropic SDK tracing and Claude API tracing in Full content mode, the mode that includes prompts and responses. The author's plan, in pseudocode:

```text
for every span in the trace:
    total_tokens += the span's token usage
    if the span is an anthropic.messages.create server span:
        save gen_ai.input.messages and gen_ai.output.messages as an eval case
```

**1. The token total is inflated.** One request's usage is recorded on several of its spans. Adding across every span counts identical tokens more than once, so the loop has to count each request's tokens a single time.

**2. The system prompt is never saved.** On the `anthropic.messages.create` server span, `gen_ai.input.messages` holds the request's messages and `gen_ai.output.messages` holds the response. The system prompt is in a third attribute, `gen_ai.system_instructions`. Please read all three.

**3. Shortened cases slip through.** Over-limit content is cut by the API or the SDK, which then sets `anthropic.content.truncated` to `true`. On request spans, the system prompt and the oldest messages go first, so the case would lack its setup. Tool spans are trimmed from the end of the result. Skip or flag truncated spans, and don't expect images or documents, which show up only as their type.

**4. The suggested limit change targets the wrong spans.** The description proposes `option.WithOpenTelemetryTracesMaxContentBytes()`. That is the Go form of the SDK setting `traces.max_content_bytes` (`Traces.MaxContentBytes` in C#, `traces.maxContentBytes` in TypeScript, Java and PHP). The server spans read here come from the API, whose limit is set on the destination in the Console.